**$25,000 a month in free credits, for two months**

A monthly $25,000 in free usage credits, lasting two months and covering usage through December 31, 2026, was offered to organizations by Anthropic on October 21, 2026. The credits accompanied that day's public beta release of the latest Claude Security, the vulnerability scanning product available to Claude Enterprise customers. Anthropic pointed readers to the Help Center for the complete terms.